**Q: Resuming is just finishing one turn, so I assumed continuations and retries are free. Can I retry in a loop until it works?**

They aren't free. With Resumable Messages (beta, header `resumption-2026-10-08`), one assistant turn can span many requests, and the Claude API charges for every request it serves. Retries count as well. Each resuming request also counts the earlier output as input. Since a turn can pause repeatedly, set a budget for the whole turn and stop when you reach it.

Retries have a second effect: repeating a failed resuming request can run server tools again. Account for that before writing an unconditional retry loop. Automatic resuming doesn't change the billing, and it takes a limit, such as `BetaAutoResumeMiddleware(max_resumes=3)` in the Python SDK.